Lucía is building a chat panel for a recipe site, and her first version prints every object the agent returns. She wants to show only the assistant's text and needs to know what kinds of objects she is sorting through.

The Claude Agent SDK for Python has three main groups of types. `ClaudeAgentOptions` holds configuration options. The message types are `AssistantMessage`, `UserMessage`, `SystemMessage` and `ResultMessage`. The content blocks are `TextBlock`, `ToolUseBlock` and `ToolResultBlock`.

To display text alone, she checks the message type first and then the type of each block in its content:

```python
from claude_agent_sdk import query, AssistantMessage, TextBlock

async for message in query(prompt="Hello Claude"):
    if isinstance(message, AssistantMessage):
        for block in message.content:
            if isinstance(block, TextBlock):
                print(block.text)
```

Messages of the other three types, and any `ToolUseBlock` or `ToolResultBlock`, fail these checks and are skipped.